The `apiRequest` method of the `ZoomAuth` class, the Node.js Server-to-Server OAuth example in the Zoom plugin's Authentication Guide, sends calls to `https://api.zoom.us/v2` followed by the endpoint path. Each call carries `Authorization: Bearer {token}` and `Content-Type: application/json`. The usage example builds the client from three environment variables and calls `/users`:

```javascript
const zoom = new ZoomAuth(
  process.env.ZOOM_ACCOUNT_ID,
  process.env.ZOOM_CLIENT_ID,
  process.env.ZOOM_CLIENT_SECRET
);

const users = await zoom.apiRequest('GET', '/users');
```